A game studio's story engine hands saved adventures between Claude models, among them `claude-fable-5-2`, and recently imported sessions from a partner's account. An alert now fires on every report of dropped reasoning, and the on-call developer wants to know which ones to silence.

The reports are `input_transformations` entries, which the Claude API returns with the beta header `thinking-binding-controls-2026-08-01`. Two reasons on a `thinking_dropped` entry aren't the developer's to fix:

- `model_binding_mismatch`: the current model can't read thinking blocks from the model that produced this one. The engine should keep sending the whole conversation.
- `organization_binding_mismatch`: a different account produced the block, so the API dropped it.

The alert belongs on `prefix_binding_mismatch`, which signals that content before a block changed. The parsing code should also skip any entry with a `type` or `reason` that it doesn't recognize, instead of treating it as a failure.